**Where did the between-call commentary go?**

An agent built on the Claude API makes one tool call after another, and its interface displays nothing in the gaps. On models that write notes between calls, the notes are delivered inside thinking blocks, and by default such blocks have no text. These notes are called progress updates. Showing them is how an application fills the silence, provided the model in use is one that writes them.